**Does Claude's API re-query my MCP server for its tools on every turn? What should turn two contain?**

It doesn't have to. Under the MCP connector's `mcp-client-2026-09-15` or `mcp-client-2026-11-21` beta header, a Messages API response begins with an `mcp_tool_listing` block for each server that the API asked for tools. That block is the recorded tool list.

For turn two, do two things. Put the assistant message back in `messages` exactly as you received it, listing block included. Send the same MCP beta header that you used on turn one. The API then works from the recorded list and doesn't ask the server again. For example, a conversation started on `mcp-client-2026-09-15` keeps sending `mcp-client-2026-09-15` on each later turn.